To pick the right model and raise quality incrementally, a practice called hill-climbing, a team can build evaluations (evals) out of the tasks it actually runs. Such an eval suite can be reused when Anthropic ships new Claude models. How to build one, apply it to model choice and keep using it is shown by Anthropic's Applied AI team in the on-demand webinar "Building with the Claude 5.5 Family," which covers Claude Opus 5.5 and Claude Sonnet 5.5.